**Q: Before I rely on activity values that Claude pulls from ChEMBL, where do they come from, and can I trace them?**

On the provider side, the ChEMBL connector queries ChEMBL's RESTful API and SQL database. The data there is standardized and manually curated, and it is extracted from three kinds of origin: medicinal chemistry literature, clinical trials databases, and high-throughput screening campaigns. Tracing is built in. All bioactivity data includes confidence scores, data validity flags, and full provenance leading back to the original publications. When Claude retrieves a value through the connector, you can check its confidence score and validity flag and follow it to the publication.